# Checklist: what to tell your linked billing customers

Linked billing (beta) lets Anthropic bill your customer's linked Claude Console organization directly for Claude requests that your platform runs. Several events leave the explanation to you.

- [ ] **Which features they pay for.** You select the payer on every `/v1/messages` or `/v1/chat/completions` request, while the Message Batches API and Claude Managed Agents aren't covered yet. If customers are charged for only part of your product, list those features. Avoid saying that all Claude usage is billed to their organization unless it is.

- [ ] **That their old API key is gone.** When you migrate a customer from a stored key, keep the key in use until the connection ID is saved, mark the requests as customer-paid, then delete the key and report that you deleted it.

- [ ] **That you unlinked them.** An Admin in your organization can unlink a customer on the Console's User profiles page, and the customer receives no email in that case, so the message has to come from you. If you unlink from your back end, Anthropic usually emails the customer.

- [ ] **How long you will cover their usage.** After a customer-paid request is refused, you may pause the feature until the customer acts. The alternative is to resend the request as platform-paid, and then the customer should hear for how long you will pay.

One figure you can't give customers is their actual charge. Your platform sees each customer's usage and what that usage costs you, never what the customer pays Anthropic.

To create, list, and update the customer profiles behind these links, you can use the User Profiles API.